**The error tells me to create a key "restricted to this organization". Mine was made in this organization, so why?**

The timing of its creation is the cause. This Claude Compliance API response is a 400 `invalid_request_error` with `error.details.error_code` set to `api_key_not_restricted_to_organization`:

```text
The Compliance API is on for this organization and off for its parent organization, and this key is not restricted to this organization. Create a new key restricted to this organization.
```

It applies to a linked Claude Console organization with Enterprise Frontier Safeguards. Your key was created there before the Compliance API turned on for that organization alone, and such a key can cover every organization under the parent. Create a new Console Admin API key in that organization and resend the request with it. The new key is restricted to that organization.